**Fragmented Data in K-12 Districts: The Problem Panorama Addresses**

A school district holds many kinds of information about each student, but often not in one place. Anthropic's case study of Panorama, an education company that builds AI tools for K-12 educators, treats this fragmentation as the central obstacle. John Kennedy, formerly founder and CEO of Mesa (acquired by Panorama in 2023), describes it this way: "One of the biggest challenges for school districts is that their data is fragmented across different systems. Student grades, assessment results, and screening data all exist in separate places, making it nearly impossible to get a complete view of how students are performing."

The consequence, according to the case study, is that fragmentation creates barriers to identifying struggling students and to giving them timely support. The case study adds that the pandemic made these challenges worse. Kennedy points to chronic absence, meaning a student misses over 10% of school days. By his figure, about 20% of students nationwide are now chronically absent, and he says this makes coordinated support even more crucial.

The structure of the school system adds a further difficulty. The case study counts 14,400 districts operating independently, with no centralized approach to these widespread educational challenges.

Panorama's response uses Claude in Amazon Bedrock, implemented through Amazon Web Services (AWS). It integrates data from multiple disconnected school systems into unified student profiles, so that information previously held apart can be viewed together. The processing is described as secure, protecting sensitive student information.